Guessing a Claude API beta name from the feature's title and a date is unreliable. The context editing beta shows why: its name begins with `context-management`, and the full value is `context-management-2025-06-27`. The convention `feature-name-YYYY-MM-DD` holds only typically, and an invalid name produces a `400` error. The value to use is the exact name given in the feature's documentation, copied unchanged into the `anthropic-beta` header or the Python SDK's `betas` parameter.